**Q: Hooks fire fine for the Claude Code subagent in my home directory, but the one that came with a repo I just cloned ignores its hooks. Why the difference?**

The difference is workspace trust. A project-level subagent's frontmatter hooks, those defined in its markdown file, run only after you accept the workspace trust dialog for the folder that contains the agent file. Accept it for the cloned repository's folder to let those hooks run.

Two kinds of subagent skip this step: user-level subagents in `~/.claude/agents/`, which explains your home-directory agent, and definitions that you pass with `--agents`. Until you trust the folder, the project subagent still runs, but Claude Code skips its frontmatter hooks and logs an error to the debug log. Trusting a parent folder isn't enough.